The field `OfBetaManagedAgentsAgent` lets Go code start a Claude Managed Agents session on a specific agent version. It belongs to `anthropic.BetaSessionNewParamsAgentUnion`, takes the place of `OfString`, and holds a pointer to `anthropic.BetaManagedAgentsAgentParams` with an `ID` and a `Version`. Anthropic Go SDK 2.16.0 and earlier spell the field with a trailing "s", as `OfBetaManagedAgentsAgents`.

```go
// wantedVersion holds the agent version number
agentRef := anthropic.BetaSessionNewParamsAgentUnion{
    OfBetaManagedAgentsAgent: &anthropic.BetaManagedAgentsAgentParams{
        ID:      agent.ID,
        Version: anthropic.Int(wantedVersion),
    },
}
```